`checked` is a required boolean on every containment entry in the NCR (nonconformance report) contract of the claude-for-manufacturing plugin, where each entry covers one place that suspect parts may be. Setting `checked: false` means the location was not verified. That is a different statement from `qty: 0`. The contract describes a location nobody has walked yet as "the most dangerous kind of containment entry" and says it must not read as clear.